Claude in Chrome leaves no identifying field on the remote sessions or chats that it produces. A complete Compliance API export for a Claude Enterprise organization therefore retrieves all sessions with `product_surface` `cowork_remote` and all chats. It also keeps both record types when they seem to overlap, because a chat can continue in a remote session and either one can contain content absent from the other.